Keeping run IDs only in memory worked for a concert-archive project until a network drop cut the stream. Back online, the developer searched for a call that returns the jobs in progress and found none.

Claude Managed Agents (beta) has no endpoint that lists workflow runs, the multi-piece jobs an agent starts through dynamic workflows. The session's events are the record, so a reconnecting client lists them with a filter.

Setting `types[]` to `workflow_run.created` and `workflow_run.status_ended` finds the open runs: those created and not yet ended. Adding `workflow_run.status_running` and `workflow_run.status_idle` to `types[]` also shows which open runs are idle, because an open run's newest status event, once it has one, says running or idle. A run paused after an interrupt might still show as running, so the archive's client treats that second view with care.